**How to set up and run the Zoom Meeting SDK demo on Linux**

These steps follow the quick start in the Linux Meeting SDK guide of the Zoom plugin for Claude.

**1. Get the SDK.** Download it from the Zoom Marketplace (marketplace.zoom.us) and extract the archive `zoom-meeting-sdk-linux_x86_64-{version}.tar`.

**2. Place the files.** The project has a `demo` folder that holds `meeting_sdk_demo.cpp`, `CMakeLists.txt` and `config.txt`. Headers belong in `demo/include/h/`, while the shared libraries and the `qt_libs` folder belong in `demo/lib/zoom_meeting_sdk/`, with the translation file in its `json/` subfolder. The guide marks the final symlink as required.

```bash
cp -r h/* demo/include/h/
cp lib*.so demo/lib/zoom_meeting_sdk/
cp -r qt_libs demo/lib/zoom_meeting_sdk/
cp translation.json demo/lib/zoom_meeting_sdk/json/

# Create required symlink
cd demo/lib/zoom_meeting_sdk/
ln -s libmeetingsdk.so libmeetingsdk.so.1
```

**3. Write `config.txt`.** It holds the meeting number, the JWT under `token`, the meeting password, a recording token, and four flags set to "true" or "false" for getting and sending raw video and audio. In the guide's sample both Get flags are on, both Send flags are off, and the recording token is empty.

```
meeting_number: "1234567890"
token: "YOUR_JWT_TOKEN"
meeting_password: "password123"
recording_token: ""
GetVideoRawData: "true"
GetAudioRawData: "true"
SendVideoRawData: "false"
SendAudioRawData: "false"
```

**4. Build and run.** From the `demo` folder, cmake generates the `build` directory, `make` compiles inside it, and the program is started from `bin`.

```bash
cd demo
cmake -B build
cd build
make
cd ../bin
./meetingSDKDemo
```